Failure diagnosis for a Claude Enterprise MCP tunnel request follows a fixed order of three checks. First comes the tunnel client's connection to Anthropic. Second is the TLS handshake between Anthropic and the proxy. Third is the proxy's routing to your MCP server. When the `tunnel-client` and `mcp-proxy` logs hold nothing about the request, do the organization, certificate, and route checks in the case "Adding the connector fails, or no tools appear".